After a round of conversations with riders, an analyst at a city bus service has pages of notes and a meeting on Friday. He needs to find patterns, decide what to fix first and show how a trip feels from start to finish.

The analysis framework of the user-research skill, in Anthropic's Design plugin (knowledge-work-plugins repository), offers four techniques, each with its own purpose:

- **Affinity mapping** groups observations into themes.
- **Impact/effort matrix** prioritizes findings.
- **Journey mapping** visualizes the user experience over time.
- **Jobs to be done** helps understand what users are hiring the product to do.

His three needs map onto the first three. He sorts the notes into themes with affinity mapping, ranks the findings with the impact/effort matrix, and draws the rider's trip as a journey map. Jobs to be done addresses a further question: what riders hire the service to do.